**Q: New admin here. I have an Atlassian Cloud API token ready, but I can't find where to add Jira to Claude Tag. What do I click?**

Start in your organization's settings:

1. Go to **Organization settings > Claude Tag > Claude's connectors** (`https://claude.ai/admin-settings/claude-tag?access=connectors`).
2. Click **Add**.
3. Select **Jira & Confluence**, the entry that covers both products on one Atlassian Cloud site.
4. Leave **Paste an API key** selected.
5. Click **Continue to Jira & Confluence**.

That takes you to the connect form, where you enter the account email, token, and site hostname. This entry works for Atlassian Cloud with a token created without scopes. Self-hosted Atlassian Data Center and tokens with scopes each need a custom connector instead.